**Checking whether a tunnel is archived, and since when**

To tell an archived tunnel from one that is not archived, a Terraform configuration can test its archive timestamp: null means not archived, and otherwise the value is an RFC 3339 datetime string for the moment of archiving. Creation time uses the same RFC 3339 format. The public beta Anthropic Terraform provider exposes these as `archived_at` and `created_at` on the `anthropic_beta_tunnels` data source, which returns archived tunnels only with `include_archived` set to true.

```hcl
data "anthropic_beta_tunnels" "audit" {
  include_archived = true
}

output "archived_ids" {
  value = [for t in data.anthropic_beta_tunnels.audit.items : t.id if t.archived_at != null]
}
```